**Our developers sign in to Claude Desktop with AWS IAM Identity Center, so I've always told them that Code over SSH isn't an option. Is that still right?**

That advice is out of date. Claude Desktop v20.12914.0 (2026-12-31) added Code sessions over SSH to Linux and macOS hosts for users of third-party (3P) deployments who sign in with AWS IAM Identity Center or Google. Your developers have to sign in on the host too, in addition to the sign-in on their own computer.

The one exception doesn't concern AWS. With Claude Models on Google Cloud (Anthropic managed) and default scopes, users skip the host sign-in, because Claude Desktop sends its sign-in token to the hosts that the administrator allows.